**Migrating to Claude Fable 5.2. I should rewrite my subagent tool description up front, right?**

Not by default. Change the description only if Claude Fable 5.2 starts more subagents than your tasks need. A rewrite helps most when your harness already invites delegation and subagents consume a large share of your tokens. If the tool has a plain description and none of your other prompts ask for delegation, you likely don't need a new one.

When you do see too much delegation, review your system prompt, skills, and agent files first for lines that tell the model to delegate. If you then edit the tool description, use it in new conversations only, because changing `tools` on a resumed conversation can fail the prefix check with a 400 error.